Does choosing Claude Platform on AWS limit stored files to ordinary request-and-response calls? It does not. An uploaded file can be referenced in a Messages API request, and it can also be given to a Managed Agents session. Both routes are Available on that platform, with all models included. The feature behind them is the Files API, which saves an upload in Anthropic's secure storage and returns a unique `file_id`.